Swapping out the signing secret of an organization webhook endpoint (beta on the Claude API) counts as a change, in the same class as creating, updating, or deleting an endpoint. A teammate whose personal key belongs to an account with the `developer` role can list and get endpoints but can't perform the swap. It takes either an Admin API key or a credential whose account holds the `admin` organization role.